An associate at an advisory firm has a deck open and types, "what am I missing before I send this out". She has not named any tool, and she does not need to. That phrase appears in the description of ib-check-deck, the deck quality checker in the Pitch Agent plugin of Anthropic's anthropics/financial-services repository. The skill is meant to be used whenever a user asks to review, check, QC (quality control), proof or do a final pass on a deck, a pitch or client materials. Its description also lists "check my numbers", "reconcile figures across slides" and "is this client-ready" as requests it covers, so everyday wording of this kind is what should bring the skill into play.